**One logger for every code execution result: which fields can it count on?**

*I'd like a shared Go function that records stdout, stderr and exit status from Claude's code runs, whichever block type arrives.*

In the Anthropic Go SDK, a `CodeExecutionToolResultBlock` offers the same `Content.Stderr` and `Content.ReturnCode` as a `BashCodeExecutionToolResultBlock`. Stdout is the conditional field: `Content.Stdout` is present unless the result is encrypted. Treat it as optional and branch on the content type:

```go
case anthropic.CodeExecutionToolResultBlock:
    switch b.Content.Type {
    case "code_execution_result":
        fmt.Println("stdout:", b.Content.Stdout, "exit:", b.Content.ReturnCode)
    case "encrypted_code_execution_result":
        fmt.Println("exit:", b.Content.ReturnCode, "stderr:", b.Content.Stderr)
    default:
        fmt.Println("error:", b.Content.ErrorCode)
    }
```

For an encrypted result, the logger records the exit code and stderr only. The `default` branch covers errors through `Content.ErrorCode`.